A network engineer at a logistics firm was trimming firewall rules. The company had already turned off web page fetching for Claude Desktop, so she questioned why an outbound host was still needed to check the domains of fetched pages.

Claude Desktop v6.6395.0 (2026-11-17) addressed this case. Where the managed key `disabledBuiltinTools` listed `WebFetch`, Code sessions skipped the WebFetch domain check, whatever `skipWebFetchPreflight` said. That second key is the one tied to skipping the check, and she no longer had to adjust it for Code sessions with the tool disabled.

Under the same condition, Setup's Firewall allowlist no longer listed `api.anthropic.com` as needed for that check. The change covered the domain check only, so she still had to consult the Firewall allowlist in Setup to see whether the host appeared for anything else.